**Q: Our platform team enforces roughly 16k output tokens per turn and won't budge. For repository work, which suffers less under that, Claude Opus 5.5 or Claude Fable 5.2?**

Claude Opus 5.5 suffered far less in Anthropic's measurements. On an internal benchmark of about 130 repository tasks, run with a plain API agent loop and a 16,384-token output cap, Claude Opus 5.5 at `medium` (its default effort) solved 58.2% and 57.0% in two runs, averaging 57.6%. Claude Fable 5.2 at `high`, its default on the Messages API, solved 19.5% and 21.1%.

For both models, a turn that reached the cap ended the attempt. One caveat applies to the comparison: different versions of the benchmark's grading code scored the two models.